A hotel booking bot asks Claude to write its reservation requests as JSON inside ordinary text, and a regular expression pulls them out. The parser breaks often. The bot runs on Claude Models on Google Cloud (Anthropic managed), which is the Claude API run by Anthropic behind a Google Cloud project.

The developer can define the booking functions as custom tools, which this offering supports, async tools included. Structured outputs are supported as well, covering strict tool use and typed structured output helpers, and they address the fragile parsing. Forced tool use, parallel tool use, programmatic tool calling and Agent Skills, both custom and pre-built, are also available.

Two additions carry a beta label here: the tool runner, and the MCP connector together with its client-side MCP helpers. Which models support each feature is stated in the **Availability** section of that feature's page.